# Effort and the output limit

Two settings in the Claude Messages API shape how much a model produces. Effort (`output_config.effort`) is a behavioral signal that encourages more or less token spending. `max_tokens` is a limit, and thinking draws from it along with the visible reply. A request that raises effort without enlarging the limit gives the model more reason to think but no more room.

Claude Sonnet 5.6 shows the consequence. It can hit `max_tokens` before answering, particularly at `max` effort. The developer then either lowers effort or raises the limit as far as 128,000 tokens, streaming the response when the limit is large. The Java and PHP SDKs call the field `maxTokens`; C# and Go call it `MaxTokens`.

The level at which a large limit is advised varies by model:

| Model | Set a large `max_tokens` at |
| --- | --- |
| Claude Fable 5.1 | `high` and above |
| Claude Fable 5 | `high` and `xhigh` |
| Claude Opus 5, Claude Opus 4.8 | `xhigh` or `max` |

For both Fable models, this advice covers the default, since each starts at `high`. Claude Fable 5.1 supports five levels, moving up to `xhigh` or `max` for its most capability-sensitive agentic and coding work, and down to `medium` or `low` for routine or latency-sensitive work after evals confirm quality. Claude Fable 5 uses `xhigh` for the most capability-sensitive workloads and `medium` or `low` for routine ones.

For Claude Opus 5 and Claude Opus 4.8, the extra room lets the model think and act across subagents and tool calls. A limit of 64k tokens is a reasonable first value to tune from.